**A deleted session whose storage never went away**

Occasionally a volume remains after a self-hosted Claude Managed Agents session on Kubernetes is deleted unarchived. Read the ID following `session_id` from the dispatcher's log:

```bash
kubectl -n cma logs deployment/cma-dispatcher --since=6m | grep "could not check the claim's session" | grep "403 Forbidden"
```

Next, with the port forwarded and `ANTHROPIC_API_KEY` set, check the session:

```bash
ant --base-url http://127.0.0.1:8400 beta:sessions retrieve --session-id <session-id>
```

Continue only on `404 Not Found` with `Session not found`. A printed session is not deleted, and the last step would destroy its files unless the reclaim policy is `Retain`. Finish on GKE with this command, substituting `sandboxclaims` elsewhere:

```bash
kubectl -n cma delete sandboxes -l anthropic.com/session-id=<session-id>
```